A status dashboard for a sailing club's race-report writer has a single countdown labeled "budget resets," and it points to the 9th, the day the developer's Claude Max plan bills. The dashboard needs two countdowns, because Claude Platform runs two schedules.

The organization's monthly spend cap resets on the first of each calendar month. The Claude API credits included with a Max, Ultra, or Team plan refresh on the plan's billing cycle, or monthly for annual plans. For this developer, fresh credits come around the 9th, shortly after the plan payment is processed, while the total measured against the spend cap starts over on the 1st. Usage paid with credits counts toward that cap, so both dates matter. The credits' expiry date appears under **Promotional credits** on the Claude Console's Billing page.